**How to move a thinking-enabled Claude API application to a different model**

Several parts of thinking on Claude Platform vary by model, so changing the model name is only the first edit. Work through these checks for the destination model.

1. **Recheck the `thinking` field.** This request field configures thinking, and each Claude model has its own handling of each value. Look up what the new model does with the value that your application currently sends.

2. **Recheck what stays in context.** A multi-turn conversation accumulates thinking blocks from earlier turns. Which of those earlier blocks are kept is decided per model, so an assumption formed on the old model may not carry over.

3. **Find out whether the model writes progress updates.** Progress updates are a feature related to thinking. They come as blocks within the response and can be streamed. Whether they are written at all depends on the model, so an interface that displays them needs confirmation that the new model produces them.

4. **If you use extended thinking, confirm support.** Extended thinking has its own model support, along with separate rules for budgets, interleaving, turn structure and caching. Establish that the destination model supports it before relying on any budget setting you already have.

Record the four answers next to the model name in your configuration notes, and repeat the checks the next time that name changes.